**How Claude Models on Google Cloud (Anthropic managed) changes an HTTP request**

Claude Models on Google Cloud (Anthropic managed) alters three parts of a Claude API request:

| Part | What to send | What to leave out |
| --- | --- | --- |
| Base URL | A project-scoped URL on `claude.googleapis.com` | `https://api.anthropic.com` |
| Authentication | `Authorization: Bearer` with a Google access token | The `x-api-key` header |
| Workspace | The workspace ID inside the URL | The `anthropic-workspace-id` header |

Identity therefore comes from Google credentials, and the URL path selects the workspace.